**Setting tool permissions for a Claude connector**

*Q: I'm looking for the "Needs approval" option on a connector and can't find it. On another connector, the Tools tab is empty. What's going on?*

"Needs approval" is now called Always ask. Owners on Team and Enterprise plans set action restrictions by selecting the connector and opening its Tools tab. Permissions there are grouped by type, such as read-only tools and write/delete tools. For a whole category or a single permission, choose Always allow, Always ask or Blocked.

If the Tools tab shows nothing to set, connect the service to your own account first.

On Enterprise plans, a member's custom role can also limit connector permissions, and Claude applies whichever is stricter, the role's permission or your setting.